`echo: http://hello-mcp:9000` is the one route in the proxy configuration of the MCP tunnels quickstart for Claude Platform, where tunnels are in research preview. The key, `echo`, is a subdomain of the tunnel's domain. The value points at `hello-mcp`, the container that runs the sample MCP server, on port 9000. With the route in place, Claude reaches that server at `https://echo.<your-tunnel-domain>/mcp`.

```yaml
routes:
  echo: http://hello-mcp:9000
```